The `ant` CLI, the command-line tool for the Claude API, starts using API version `2026-10-21` at version 2.0.0. Upgrading to that version is how a CLI user switches from `2023-06-01`. Two ways of getting the tool are unaffected by the new major version: the Homebrew command stays the same, and so do the release downloads. Installing with `go install` is the exception, because that path now includes `/v2`.